A game developer, Chidi, likes to think aloud into the microphone in the Claude Code VS Code extension. After one long monologue about a level loader, he sees `Dictation stopped at its 10-minute limit` and worries that his words were lost or sent half-finished.

Neither happened. That message is one of three that mean the extension ended a voice dictation recording:

- `Dictation stopped: no speech recognized for 60 seconds`
- `Dictation stopped at its 10-minute limit`
- `Dictation stopped: this panel was hidden`

In all three cases, the words recognized up to that point stay in the prompt box and are not sent. To continue his explanation, Chidi clicks the microphone button again and keeps talking, which adds more words to the prompt.